**Don't allow on the personal connector prompt**

**Don't allow** is one of three choices on the prompt Claude Tag shows in a Slack thread when a task needs a user's personal connectors, the tools on their claude.ai account. It declines that request, and Claude doesn't use the user's connectors for it. The refusal covers only the current request, and a later one can bring the prompt back.